A materials manager at a bicycle parts maker asks for every open purchase order from the last quarter. The answer holds thirty rows, yet he remembers placing far more. No warning appeared, so he suspects that something was cut off.

He is right to suspect it. The Claude for Manufacturing plugin's ERP connector file states that searches in Infor M3, the ERP system at his plant, stop at about 30 rows and give no notice that they did. Whenever a call returns 30 or more rows, the plugin's skills are told to assume that more exist. The skill narrows the filter by date, item or status and pulls again, continuing until a page comes back with fewer rows. The file also requires the skill to say in the data quality report when a source was pulled in slices.